**Q: After launching Claude Code with `--channels`, how can I tell whether the plugin was actually picked up?**

Read the startup screen. Suppose you start the fakechat demo channel:

```bash
claude --channels plugin:fakechat@claude-plugins-official
```

Claude Code displays a channels notice stating that messages from `plugin:fakechat@claude-plugins-official` inject directly in this session. A channel, currently a research preview feature, is an MCP server plugin that pushes events into your running session, and the notice names the plugin you passed.

Look underneath that notice too, because the notice alone doesn't prove that everything is fine. When the plugin isn't installed, or isn't on the approved allowlist, a warning line appears below it and names the problem. A missing fakechat install is fixed by running `/plugin install fakechat@claude-plugins-official` at the Claude Code prompt.